**As an admin, I assume `${VAR}` entries in Claude Code's managed MCP allowlist pick up env values from a settings file. Correct? And how do I see why a server won't connect?**

That assumption stopped holding in Claude Code 2.1.219. From that release, `${VAR}` entries in managed MCP allowlists and denylists resolve from the startup environment and from managed-settings env, instead of from settings-file env.

For connection failures, 2.1.219 added the HTTP status and the error text to both `claude mcp list` and `/mcp` when a server fails to connect. It also began warning about MCP config values that contain hidden leading or trailing whitespace.